**Design note: planning a Claude workload for a key management outage**

*Context.* Our Claude Platform workspace uses a customer-managed key (CMEK): Anthropic encrypts our data under a key we hold in our own key management service. We obtained it through Enterprise Frontier Safeguards, which is in beta. This note covers the case where that service becomes unreachable for long enough that requests fail.

*Messages API traffic.* These requests come back as 503 errors carrying the code `cmek_key_unreachable`. They are retryable, so our application will hold the failed requests and send them again.

*Batch traffic.* We add no retry logic for the outage window here. The Message Batches API retries on our behalf until the key is available or the batch expires. Expiry is the limit on that help, so after a long outage we check whether any batch expired before the key came back.

*Existing data.* An outage leaves what is already stored untouched. What it interrupts is decryption: once the key stops working, Anthropic can't decrypt data under the key until our service is reachable again.

*Data from the outage itself.* Any record that Anthropic can't encrypt during the outage isn't kept. We treat that period as a possible gap in records, one that restoring the service won't fill.

*Decision.* Retry Messages API calls ourselves, let batches retry, and make restoring access to the key management service the first task for whoever is on call.